Whether a schema leaves enough room is the test for picking a consistency method on the Claude API. A ticket classifier whose JSON fits a schema completely should use the feature called structured outputs. If the developer finds the schema too restrictive for the response they want from Claude, the fitting tools are prompting techniques: an exact format description or sample outputs placed in the prompt.